**Briefing in Questions: prior-auth-review-skill**

*What is being evaluated?* A Claude Code skill in Anthropic's GitHub repository anthropics/healthcare that automates the payer's review of prior authorization (PA) requests.

*What benefit does it claim?* According to its SKILL.md, a review that takes 30-60 minutes would take under 5 minutes, and 40-60% of clear-cut cases could be auto-approved. These numbers are the value proposition that the file states.

*How does a reviewer call it?* The direct invocation is "Use the prior-auth-review-skill". The skill's description lists other phrases for which it should be used: "Review this PA request", "Process prior authorization for [procedure]", "Assess medical necessity" and "Generate PA decision".

*What must be in place?* Three healthcare MCP (Model Context Protocol) connectors are required. The NPI MCP Connector verifies healthcare providers via NPPES. The ICD-10 MCP Connector validates and looks up diagnosis codes. The CMS Coverage MCP Connector supplies Medicare coverage policies, namely NCDs and LCDs.

*Can it recommend a denial?* The skill's two documents differ. A rubric in `references/rubric.md` sets the outcome of failed validation checks, and the SKILL.md summary of it sends STRICT policies (provider verification, invalid codes, criteria NOT_MET) to automatic DENY, LENIENT policies (insufficient evidence, missing policy) to automatic PEND, and unclear cases to PEND. The README, however, says that the AI in default mode recommends only APPROVE or PEND and never DENY. It also requires human review of every recommendation.